**The content-strategy skill: purpose and output**

Anthropic's Small Business plugin, published in the GitHub repository anthropics/knowledge-work-plugins, includes a skill named content-strategy. The skill analyzes sales data to find a business's top performers and slow movers, layers in seasonality, and turns the result into a prioritized 30-day content brief that says what to push, what offers to run and what to hold. It is meant for moments when a small business owner asks what to post, wants a content plan, asks what's selling, or asks what to promote this month.

The output is strategic only. The skill does not schedule a calendar and does not make creative assets. Asset generation belongs to a separate skill, `social-content-engine`, and Claude is instructed to get the owner's approval before the brief feeds into it.

Six parts make up the brief:

1. **Executive summary**, in 1–2 sentences.
2. **Push hard**, naming the top 2–3 products, with a recommended content angle such as a case study on ROI or a how-to video.
3. **Hold steady**, for middle performers, which keep their visibility without any heavy lift.
4. **Reposition or pause**, for slow movers, where discounting, bundling or pausing are the options to consider.
5. **Seasonal opportunities**, covering what is coming next month that the owner should position for now.
6. **Recommended offers**, a bundle, discount or free-trial strategy based on the data.

As an example length the skill gives 200–400 words, described as "brief and actionable, not essay-length."